An organization owner hears from a peer at another agency about an analytics connector in Claude Desktop, but it is not available to him. In Claude for Government, this depends on the **Organization Analytics connector** setting, on the **Config** page of the admin portal. The setting makes the Organization Analytics connector available to organization owners in Claude Desktop, and it is off by default, so nothing is broken on his device.

Turning the setting on makes the connector available. The audience is organization owners, and the product it applies to is Claude Desktop. When the setting is off, requests to the connector are refused, so an owner whose requests to it start failing should check whether the setting was switched off.